A customer may ask for a repeat part by its number alone, sending no geometry at all. The claude-for-manufacturing plugin then has nothing to build a geometry estimate from, so it produces none. Two outcomes remain: the line is priced after Gate 3 from its routing or actuals, or the customer is asked a question. The geometry estimate contract classifies this situation with the `geometry_path` value `none`.